**Q: Surely a federation rule's `condition` can just be `true` when it shouldn't filter anything?**

It can't. A constant-true expression such as `true` is rejected with 400. As documented for the `anthropic_federation_rules` data source of the Anthropic Terraform provider, `match.condition` is a String holding a CEL expression over the claims of the verified JWT (JSON Web Token). It exists for logic that the structural matcher fields can't express, such as checks on non-string claims, which `match.claims` cannot match.

Two further limits apply to the expression. It must evaluate to a boolean, and it may reference only the `claims` variable. When `condition` is populated, it has to pass along with every other populated field under `match`.